A source-IP allowlist on your OAuth authorization server breaks OAuth flows for an MCP tunnel on Claude Platform (research preview) when it blocks Anthropic's back end from `/token`, `/register` and the discovery endpoints. One remedy is to allowlist Anthropic's egress ranges. The alternative routes these backend-to-backend OAuth calls through the tunnel and leaves the browser-facing `/authorize` endpoint on your existing public hostname.